A finance analyst asks Jonas what one processed claim costs on the Claude API. His dashboard logs only the final Sonnet decision, so the figure leaves out all the research that Haiku helpers did first.

For a decomposed agent, where subagents gather facts and an orchestrator call decides, the Claude Cookbook's "Cost Optimization on the Claude API" (August 9, 2026) sums cost and request count across every call. Condensed from its Python function:

```python
cost, turns, facts = 0.0, 0, []
for task, tools in subagent_tasks:
    line, c, _, n = subagent(f"Claim {claim['id']}: {task}", tools)
    cost += c
    turns += n
    facts.append(line)
# r is the Sonnet orchestrator's response
return verdict, cost + usage_cost(r.usage, SONNET), turns + 1
```

`subagent_tasks` stands for the list of task and tool pairs. `subagent` and `usage_cost` are notebook helpers, not SDK methods: the first returns a finding with its cost and request count, and the second prices a response's `usage`. The `+ 1` counts the orchestrator request. Jonas should report these totals.